Before linking health records to Claude, a US user on the Pro, Max, or Ultra plan should gather three things: a phone, a valid US government ID, and logins for their health portals. The phone is needed because the identity check hands off from the desktop by text code or QR code and switches back automatically when done. Expect to supply a phone number and email address, take a selfie, and photograph both sides of the ID. In the HealthEx connector's few-minute setup, this check starts with the Verify with CLEAR button.